**Q: My understanding is that the legal-response skill in Anthropic's legal plugin screens a situation before it drafts anything, not afterwards. Is that correct?**

Yes. In the Legal Productivity Plugin's `/legal-response` workflow, Claude is told to check escalation triggers before generating any response. An escalation trigger is a characteristic of the situation that means a templated response should not be used. The check is the third step, after identifying the inquiry type and loading the template.

The skill defines one set of universal triggers that apply to all categories of inquiry. It adds category-specific triggers for five kinds: data subject requests, discovery holds, vendor questions, NDA requests, and subpoenas or legal process.